**Finishing a task when no tool is available**

Some tasks call for tools that Claude cannot reach. Anthropic's answer is to let Claude work the screen directly: it points, clicks and moves through what is displayed until the task is done. Opening files, browsing and running dev tools all happen automatically, without setup, according to Anthropic. The user switches this on, and the feature is called computer use, offered in Claude Cowork and Claude Code.